**How to prepare healthcare metrics with the datapack-builder skill**

These steps follow the datapack-builder skill in the investment-banking plugin of Anthropic's financial-services GitHub repository. The skill turns financial data into data packs, which are Excel workbooks ready for investment committee review. The steps apply when the company is in healthcare or services.

1. **Collect the six groups of key metrics.** They are locations or facilities, providers or employees, patients or visits (the volume metrics), revenue per visit, payor mix and same-store growth.

2. **Assign a format to each row.** Show locations and visits as plain numbers. Show revenue per visit as currency. Show rates, including payor mix and same-store growth, as percentages.

3. **Lay out the sheet to the professional standards in the skill's final delivery checklist.** Make headers bold and left-aligned, and align numbers to the right. Indent sub-items by 2 spaces. Put a single underline above subtotals and a double underline below final totals. Freeze panes on the headers, keep one consistent font throughout, and use minimal borders, only for structure.

4. **Cite every data cell.** The checklist's documentation items ask for each data cell to be cited from its origin with comments and links. A citation can be a document page number, a URL or a data source reference.

5. **Record the reasoning and the gaps.** Explain all normalization adjustments, such as restructuring charges added back to EBITDA. Document each assumption with its rationale, and note any data limitations.